**Q: After running `claude plugin eval`, git shows a new `results` folder. What's in it, and should I commit it?**

Leave it out of version control by adding `results/` to `.gitignore`:

```text
results/
```

Every Claude Code plugin eval run with at least one case writes a `results/<timestamp>/` directory inside the eval directory, which is `evals/` by default. It contains two renderings of the same result data. `aggregate-result.json` is the document that a CI script can parse. `report.html` is a single self-contained file that makes no external requests, so you can open it from disk or attach it to a CI job.